**A user started chatting at 11:50 pm and the conversation errored a few minutes into the next day. Coincidence? Model is Claude Sonnet 5.6.**

Check whether your system prompt contains today's date. Claude Sonnet 5.6 has preserved thinking, and the `system` prompt is part of every thinking block's prefix, the content the prefix check compares. When the date rolls over at midnight and your app writes the new one into `system`, the prefix of the thinking already in that conversation changes. That thinking becomes invalid, and the next request can fail. The append-only fix is to keep the system prompt exactly as it was when the conversation began, old date included, and tell Claude the new date in a message added at the end.